**Q: When tags change on a Claude Code session or routine, how do I tell what was added from what was taken off?**

Two optional arrays split it for you, and they have the same names on both activity types in the Compliance API feed (GET `/v1/compliance/activities`). `ccr_session_tags_updated` covers Claude Code sessions, and `ccr_routine_tags_updated` covers routines, which the apps also call scheduled tasks.

- `set_claude_project_tag_key_ids` lists the tag keys whose value was set or changed.
- `removed_claude_project_tag_key_ids` lists the tag keys whose value was removed.

Each entry is the tagged ID of a tag key. A newly set value and a changed value both land in the first array. Since each array is optional, write your parser so that it accepts an event in which either one is missing.